Safety Cases API availability covers three platforms, each in beta: the Claude API, Claude Platform on AWS, and Claude Models on Google Cloud (Anthropic managed). The API lists, reads, and responds to Safety Cases, which Anthropic sends to an organization for review. Setup begins the same way on every platform, by turning on the Compliance API if it is off. One request rule is also shared: each call has to carry the `anthropic-version` header.